**Q: I've written grants for fifteen years. How much of the funding cycle does the Claude for Nonprofits plugin reach?**

Anthropic's description runs from finding funders through follow-up. The funding skills in the Claude for Nonprofits plugin can find funders, give a breakdown of any grant call, and draft proposals from the organization's own material. They then follow through with meeting prep, thank-yous, and reports. Anthropic groups this work under the heading "Manage funding." The plugin comes installed for every verified nonprofit, and an organization starts by giving Claude its context before using these ready-made skills.